**`forceLoginMethod` and `forceLoginGatewayUrl`**

`forceLoginMethod` and `forceLoginGatewayUrl` are the two login keys in Claude Code's `managed-settings.json` that route each developer's `/login` to a Claude apps gateway, the service an organization runs for developer sign-in and inference routing. The first takes the value `"gateway"`, and the second holds the gateway's URL.

```json
{
  "forceLoginMethod": "gateway",
  "forceLoginGatewayUrl": "https://claude-gateway.internal.example.com",
  "parentSettingsBehavior": "merge"
}
```

The third key shown, `parentSettingsBehavior`, is not a login key. It keeps Claude Desktop's delivery of the egress allowlist to its embedded Claude Code sessions working.